`inline-tools-2026-09-15` is the beta that a Claude SDK tool runner must be created with before its tool set can change mid-loop, and the platform has to accept that beta. With it, `add_tools()` adds tools and `remove_tools()` removes them. TypeScript and PHP spell these `addTools()` and `removeTools()`, Java uses the singular `addTool()` and `removeTool()`, and C# and Go use `AddTools()` and `RemoveTools()`. The helpers apply only to models that support mid-conversation system messages and tool changes. The tool runner itself is also in beta.